A reporter covering aid work has a draft headline about hours saved by AI, and her editor asks whether speed is really the whole story. Kristy Crabtree, global lead of technology for programs at the International Rescue Committee (IRC), says it is not. The IRC piloted offline health dashboards built with Claude Enterprise in Burkina Faso, and half of surveyed pilot users reported saving four or more hours per month. Crabtree, quoted in Anthropic's customer story on the IRC, draws a wider conclusion with two conditions attached. "The lesson from Burkina Faso is not simply that AI can make analysis faster," she said. "It's that, when paired with local expertise and appropriate safeguards, it can help teams turn existing information into earlier action—strengthening how programs respond to the needs of the people and communities they serve."